Midway through a migration, a used-bookstore marketplace has an older token credential for its inventory MCP server and a new secretless one for the same URL. The developer guesses that the newer kind automatically takes priority and starts writing a special case into her session launcher.

The new credential is of type `wag`, a workload authorization grant, which is a beta feature of Claude Managed Agents. It gets no special treatment when several credentials match one server. A `wag` credential follows the same rules as other MCP credentials, both for duplicates inside a single vault and for matches spread across several vaults.

Her launcher needs no separate logic for the type. A session uses one credential for each server URL, so the plain approach is to keep the `wag` credential in its own vault and reference that vault at session creation.